**I'm the Primary Owner of our Enterprise account. Since organization instructions take priority, can I use them to switch off Claude's content policies for my team?**

No. Organization instructions, the custom instructions that Owners and Primary Owners on Claude Team and Enterprise plans set for chat, Claude Cowork, and Claude Code, can't disable Claude's built-in safety guidelines or content policies. Any instruction that conflicts with Claude's core training won't be followed.

The priority you're thinking of is narrower: organization instructions take precedence over individual user instructions, the ones each person sets for their own conversations, when the two directly contradict. That precedence doesn't extend to safety behaviors. Use the field for communication standards, formatting requirements, compliance guidance, or domain-specific context.